To give an agent a bundle of content that is already compressed, a developer can skip unpacking it beforehand. A Claude Managed Agents session (beta) accepts the compressed file as a mounted resource, and bash is the means by which the agent can extract its contents in the sandbox. Both `.tar.gz` and `.zip` archives are supported this way. A Python `resources` list that mounts a tarball looks like this:

```python
resources = [
    {"type": "file", "file_id": "file_abc123", "mount_path": "/bundle.tar.gz"},
]
```